**After compaction I tidy my Claude conversation history and remove old tool calls. I use async tools with preserved thinking. Is that cleanup safe?**

Part of it is risky. Async tools are slow calls answered first with `status: "running"` and finished later. Both running results and late results pass preserved thinking's prefix check, so normal operation is fine. After a compaction summary, however, dropping or editing a call that was still running at that point can fail the check, and so can dropping or editing that call's latest result before it.

Other edits can fail it too, including adding or editing the wait tool entry, and editing a result that comes before a response with a thinking block. The list is not exhaustive, and the outcome of a failed check depends on the model.